**How much detail should a Claude prompt include?**

*I thought a smart model would figure out what I mean, so I keep my prompts short. Is spelling things out a waste?*

No. Current Claude models, including Claude 4.6 and later models and Claude Haiku 4.5, respond well to clear, explicit instructions, and being specific about the output you want can improve results. State the output format and the constraints you want. A helpful picture is a brilliant but new employee: highly capable, yet lacking context on your norms and workflows. Someone in that position can't know how your team lays out a report unless you say so. With Claude, the more precisely you explain what you want, the better the result.